When a Claude eval reports a cost, three questions decide how to read it. Which price sheet was used? Were cached tokens priced as cached, or was all input counted flat? Were promo or standard prices applied? Different answers can move the same run's cost by several times. Together the answers form the pricing basis, which a cost-reduction search locks and states before it begins.